Auto mode in Cowork changed on macOS and Linux with Claude Desktop v6.28899.2 (2026-11-19) for third-party (3P) deployments. Where `autoModeEnabled` was `true`, its safety check, and not an approval card, decided whether Claude could save a skill, request a folder or change a scheduled task. A folder outside `allowedWorkspaceFolders` was still refused. On Windows, the approval card remained.